An arts education charity with two part-time staff has just won a grant, and its program lead asks whether the paperwork that comes with it is something she can squeeze in on weekends.

The grant-rfp-writer skill in Anthropic's small-business plugin tells Claude not to soften the answer. Once an award is made, it instructs Claude to say plainly what the ongoing burden is. Its gotchas file notes that for a small nonprofit, quarterly narrative and financial reporting is real work that has to be staffed. This sits alongside the skill's instruction to calendar every reporting date, drawdown deadline and renewal date with lead time. The file ties both to the same risk: the work feels finished at submission, and a missed report can cost the next award.